**The `vcs.ref.head.*` attributes in Claude Code telemetry**

`vcs.ref.head.revision`, `vcs.ref.head.name` and `vcs.ref.head.type` are attributes of the OpenTelemetry event `claude_code.tool_result`. They identify the commit made by a successful `git commit` that the Bash or PowerShell tool ran. The revision is the commit SHA, the name is the branch it was committed on, and the type is `branch`. For a commit made on a detached HEAD, the name and type are omitted. These attributes require Claude Code v2.1.269 or later and this setting:

```bash
export OTEL_LOG_TOOL_DETAILS=1
```